# Worked example: desktop app policy for an iOS team

An administrator supports developers who use Claude Code in the Claude desktop app on macOS. Managed settings already require the sandbox (`sandbox.enabled` is `true`, `sandbox.allowUnsandboxedCommands` is `false`) and cap versions with `requiredMaximumVersion`.

**Simulator tools.** Under a required sandbox, Claude's tools for the iOS Simulator pane can be off, because `allowMobileSimulatorToolsOutsideSandbox` is unset by default. The administrator sets it to the Boolean `true`, the only value that takes effect, after confirming that the team has Claude Desktop v5.1231.0 or later. The cost is that builds and apps Claude launches through these tools run outside the sandbox.

**External pages.** The administrator also wants Claude kept from reading or acting on external pages in the Browser pane, and sets `browserExternalPageTools`. Developers can still visit external sites themselves, and Claude's tools still work on local dev server previews in the Code tab. In Cowork and chat the limit is wider: Claude's tools don't work on pages in the built-in browser, localhost included.

The keys added to `managed-settings.json`:

```json
{
  "allowMobileSimulatorToolsOutsideSandbox": true,
  "browserExternalPageTools": "disabled"
}
```

Developers working in the terminal see no difference, as the CLI ignores both keys.

**The version ceiling.** A desktop app update can make the app's own copy of Claude Code newer than `requiredMaximumVersion` allows, which stops local Code tab sessions from starting. The administrator turns off the desktop app's auto-updates, an option on macOS and Windows. An install from the Microsoft Store would still be updated by the Store.